Marcus leads a small web team, and a junior colleague asks him a fair question: when Claude Code hands part of a job to a helper, where does that work actually happen, and what comes back? Marcus wants an accurate explanation that he can give in a minute.

The helper is called a subagent, an isolated assistant in Claude Code, and delegation to it has three parts. First, Claude Code spins up a separate context window, a working space distinct from the one that holds the main conversation. Second, inputs flow into that window, so the subagent has something to work from. Third, a summary comes back to the main conversation. Marcus can tell his colleague that the subagent does its work separately and returns just the information that is needed.